**An old prompt habit**

A developer porting a physics homework tutor to the Claude API carries over a line from an earlier prompt: "Think step by step before you answer." He is unsure whether to keep it, and he wants a plan in case the explanations turn out thin.

When a request uses thinking, the feature through which Claude works on a problem before answering, that instruction is not needed. Start without it, because thinking already does the work.

If the tutor's answers are shallow, make changes in this order:

1. Raise effort first. Effort sets how many tokens Claude spends on the whole response, including how often and how deeply it thinks.
2. Then steer thinking from the prompt.

He can delete the line, test the tutor on real problems, and adjust effort before rewriting any prompt text.